Teams without Luminance or Kira can still run extraction in the Corporate Counsel Plugin (`corporate-legal`) from Anthropic's claude-for-legal repository. The deciding setting lives in the practice profile, `~/.claude/plugins/config/claude-for-legal/corporate-legal/CLAUDE.md`: when it records that there is no tool, the direct skill handles all extraction. Passing work to one of those two products is an optional feature known as AI tool handoff, carried out by the ai-tool-handoff skill.